**What an archived tag key or value permits**

An archived project tag key supports removal but no additions in the Claude Admin API (project tags are in beta). Code can remove the key's value from a project. It can't give a project a new value for that key, and it can't add values to the key's list. An archived value has its own restriction: it can't be set on any project that doesn't already have it.